**Q: My MCP server runs on my laptop at 127.0.0.1, and I figured that's as private as it gets, so Anthropic's tunnel proxy should be happy to forward to it. Right?**

It won't by default. Anthropic's mcp-proxy refuses both loopback and public upstreams as protection against SSRF (server-side request forgery). The upstream MCP server, meaning the one the tunnel forwards to, has to meet two conditions: the proxy container must be able to reach it, and it must resolve to an RFC1918 private address in `10/8`, `172.16/12` or `192.168/16`.

If your server is containerized, the `/create-docker-mcp-tunnel` command in the mcp-tunnels plugin adds it as a service in the same Docker Compose file as the proxy, so that both share one network.